An agent that should use bash, file operations and code execution without your client running those tools needs three things in its definition: a name, a model ID such as `"claude-opus-5-6"`, and the built-in toolset. With Claude Managed Agents (beta) in Python, the toolset is requested by a single entry in `tools`, and the call that accepts all three arguments is `client.beta.agents.create()`.

```python
client.beta.agents.create(
    name="Report Builder",
    model="claude-opus-5-6",
    tools=[{"type": "agent_toolset_20260401"}],
)
```